# Symptoms of a badly held `wait` call in a Claude chat app

In async tools on the Claude Messages API, Claude calls the wait tool (`wait_20261101`) and the application may hold that call, leaving it unanswered until something happens. Several complaints trace back to the hold.

**The chat freezes although no job exists.** Claude can call `wait` with nothing running. No result can come, so answer right away.

**A quick lookup is stuck behind a long job.** The response called `wait` together with another tool. A single message answers every call of a response, so holding postpones that tool's first result. Skip the hold, including when the other call is a server tool call or an MCP connector call that has no result.

**The request after a long wait misses the prompt cache.** The hold outlasted the cache's lifetime, which loses the cache.

**A user's question sits unread during a hold.** A user message should end the hold. Answer `wait` with an ordinary `tool_result`, add any late results (follow-up results for running calls), and place the user's text last in that same `user` message. If a call stays running, Anthropic recommends ending the answer's `content` with a space and the instruction shown here:

```json
{
  "role": "user",
  "content": [
    {
      "type": "tool_result",
      "tool_use_id": "toolu_05",
      "content": "No news. The wait ended after 18 seconds. If a message from the user follows that you have not answered and it needs a tool call, make that call now. Otherwise write your reply in a response with no call, even if you can only say that the work is still running. Do not call wait in that response."
    },
    { "type": "text", "text": "Is the report close to done?" }
  ]
}
```